`overrides` and `multiplier` are the two fields of Claude Code's `modelPricing` managed setting, which makes reported costs use contracted rates (Claude Code v2.1.242 or later). `overrides` holds each model's per-million-token rates. `multiplier` expresses a flat discount when it is below 1 and a markup when it is above 1. An administrator can fill in either field or both, using the terms from the contract. A markup has a higher version requirement than the setting itself: Claude Code v2.1.271 or later.